**A tutoring app that feels slow and costs too much**

Priya runs a small tutoring app built on Claude through Amazon Bedrock. Each student question travels with the same long lesson text, and she has two complaints: replies take longer than she would like, and the monthly bill keeps growing. She has considered trimming the lessons, but students need the full material.

Prompt caching is the feature that fits. It speeds up Claude's responses and reduces the cost of text generation by reusing computational work from previous requests. The first request containing a lesson writes Claude's work on that text to a cache, and follow-up requests containing the same lesson can read it back. The cache lives for 5 minutes, and it helps only when the same content is sent repeatedly, as happens when a student asks several questions in a row.